**I went looking in the MCP Registry for star ratings or a "best servers" list and found nothing like that. Who is this thing even for?**

Primarily for downstream aggregators: services such as MCP server marketplaces that consume the registry's data. The metadata in the MCP Registry, which is currently in preview, is deliberately unopinionated.

Opinion gets added one layer down. An aggregator can curate the servers or attach additional metadata, community ratings being one example. If you want ratings or a curated selection of MCP (Model Context Protocol) servers, a marketplace built on the registry is where they could appear.